**Q: How is written AI context different from what experienced people on a project just know?**

According to Anthropic's article on the MacCoss Lab's Skyline project, the differences are who can use it and how long it lasts. AI context, meaning the recorded project knowledge that Claude Code is given to work from, is available to every contributor once it has been built. It also persists across the project's lifetime in a way that, the article says, human institutional knowledge never does. The point is made about open source projects such as Skyline, the University of Washington lab's protein analysis software, where no contributor is guaranteed to still be around next year.